A platform lead named Wen pushed a bundle of code-review conventions to every engineer at her game studio last quarter. Some engineers complain that it takes up room Claude could spend on their code, and others say they have never seen it do anything. Her only evidence so far is a chat poll with six replies.

The bundle is a plugin rolled out to the studio's Claude Code users, Claude Code being Anthropic's command-line coding tool. For a plugin distributed this way, the organization can measure two things: what the plugin costs in context and whether the plugin is used. Those figures are in Claude Code rather than the developer portal, which serves directory listings.

For a look at individual skills, Wen can run `/skill-doctor` in a Claude Code session. It shows what each installed skill costs in context and how often Claude has invoked it.